**`not_attested` vs `descriptive` in Security posture: both look like "no verdict" to me. Can I lump them together?**

Keep them apart, because they describe different situations. In claude.ai Security posture, `not_attested` applies to a manual control, one whose setting Anthropic cannot read, when no attestation is in effect. Someone recording an attestation on the page gives it a rating.

`descriptive` means the control is not rated, and that remains true even when it has been attested. It covers information-only controls such as `allowed_invite_domains`, which have no recommended value, along with controls that do not apply and controls that could not be read. So a `descriptive` result doesn't always point to an information-only control.